For test data, the On-Call Kit (the anthropics/oncall-kit repository on GitHub) includes made-up incident threads that mimic a team's incident channel. One such thread follows an incident from the alert through investigation, root cause and fix to resolution, written as chat messages from an alerts bot and an engineer. These fixtures live in the directory `test-fixtures/corpus/threads/`, and the example described here is `INC-2018.md`, dated 2026-06-09 and labeled "FICTIONAL — test fixture" to mark it as invented. In it, an `mq-depth` alert is traced to a slow overnight drain and a capacity dip that auto-recovered.